**`failed` status with a credential error in `McpServerStatus`**

`failed` has a specific meaning in the Claude Agent SDK when the `error` in a server's `McpServerStatus` entry starts with `Couldn't read the stored credentials` or `A request to MCP server`. `McpServerStatus` is the entry that holds the status of a Model Context Protocol (MCP) server, a provider of external tools. With either prefix, Claude Code couldn't read its credential store. This case arises when the server returns an authorization challenge and there is no token to send, and the agent run goes on without that server's tools.